**Our team policy bans beta SDK features in production. With Claude's Go SDK, does that leave us any way to get JSON that follows a schema?**

It does. Structured outputs work through the stable `client.Messages.New` method, provided you supply a raw JSON schema: a schema written out directly instead of generated from a Go type.

The part your policy rules out is the struct convenience. Passing a Go struct as the schema, so that the SDK generates and transforms the JSON schema and unmarshals Claude's response into the struct, is in beta in Go and goes through `client.Beta.Messages.New`.

For your service, that means writing the JSON schema yourself and staying on `client.Messages.New`. A project that allows beta features can choose the struct route.